**Q: I turned on Active in the Claude Code VS Code sessions list, expecting only running sessions. Why are idle ones still showing?**

**Active** covers more than running work. With it on, the Claude Code VS Code extension lists sessions that need your input, are working, or are unread, plus the session in whichever Claude tab you focused last. If you've also checked other entries in the **Filter by status** menu, every session matching those checks is shown as well, so checking **Completed** adds completed sessions.

The filter requires Claude Code v2.1.271 or later. It appears as a toggle at the top of the list; if the toggle isn't there, check **Active** in the **Filter by status** menu. Archived sessions stay hidden while any filter is on.